**The observation checklist for long agentic runs on Claude Fable 5.2**

The observation checklist belongs to step three of migrating to Claude Fable 5.2, in which a developer runs their longest agentic tasks. It lists five things to note:

1. The model stops early, before the work is done.
2. It asks for approvals that it doesn't need.
3. It goes quiet during a long turn.
4. It delegates more than the task needs.
5. It adds to existing code where a restructure was wanted.